Sign-in works for the analysts on Wei's data team, but every prompt they send from Claude Code through the company relay fails. Wei traces the failure to the model calls, which come back with `403 PERMISSION_DENIED`.

The relay is Claude apps gateway, forwarding requests to Google Cloud's Agent Platform as its model upstream. This error has two causes to check. The first is identity: the runtime may not be using the `claude-gateway` service account. On Cloud Run the fix is to set the flag below at deploy, and on Google Kubernetes Engine (GKE) it is to bind Workload Identity.

```bash
--service-account="claude-gateway@${PROJECT_ID}.iam.gserviceaccount.com"
```

The second cause is model access: the model may not be enabled in Model Garden for the project. Each Claude model has to be enabled there. Wei finds the service account set correctly, so he enables the Claude models his team needs in Model Garden.